**Q: I gather the one-line summary at the top of a Claude Code command file matters for being found in a marketplace, and that it ought to say specifically what the command does. True?**

True. That line is the `description` field in the command's YAML frontmatter, and the marketplace guide in the plugin-dev plugin's command-development skill treats descriptive naming and descriptions as part of command discovery. It labels this example good:

```markdown
---
description: Review pull request with security and quality checks
---
```

It labels this one bad, because the description is vague:

```markdown
---
description: Do the thing
---
```